**Worked example: sizing and shutting down a raw video recorder on Windows**

A developer is building a recorder with the Zoom Windows Meeting SDK, following the Zoom plugin's raw video capture guide.

The first choice is resolution. The guide calls `ZoomSDKResolution_360P` good for analysis because it needs less CPU and bandwidth, and `ZoomSDKResolution_1080P` good for recording because of its quality. Since the goal is a recording, the developer writes:

```cpp
videoHelper->setRawDataResolution(ZoomSDKResolution_1080P);
```

Next comes a memory estimate. Each uncompressed 1920x1080 YUV420 frame is 3.11 MB, and 30 of them per second add up to about 93 MB/sec. A 1280x720 stream would be 1.38 MB per frame, or about 41 MB/sec at the same rate. Following the guide's recommendation for high performance, the developer adds buffering and moves processing to separate threads.

When recording ends, the developer unsubscribes from the participant's video stream and then stops raw recording on the recording controller, guarding each call with a null check:

```cpp
if (videoHelper) {
    videoHelper->unSubscribe(userId, RAW_DATA_TYPE_VIDEO);
}
if (recordingCtrl) {
    recordingCtrl->StopRawRecording();
}
```

Last is cleanup. The renderer delegate, the object that receives frames, is deleted by the SDK automatically, so the developer must not call `delete` on `videoDelegate`. Clearing the pointers is enough:

```cpp
videoHelper = nullptr;
videoDelegate = nullptr;
```